Every evening the developer of a crossword-clue generator saves a fresh progress page with the date in its name. The puzzle editor keeps opening yesterday's copy, and once she mistook a half-finished round for a final score.

Claude's hillclimb workflow tries variants of an app against an eval set in rounds, and its defaults for hand-written pages (those beyond the generated `report.html`) address both problems. After each step or round finishes, the build script rebuilds the page in place under the same file name. A new file per step is not created, so the editor has one page to open.

A round that is still running is labelled `N/M cases`. If 18 of 50 clues have been processed, the round reads `18/50 cases`, which tells the editor that it has not finished. The same rebuild-in-place default holds for pages made during the eval-building steps.